**Excel valuation tabs in initiating-coverage Task 3**

Task 3 (Valuation Analysis) of the initiating-coverage skill in anthropics/financial-services tells Claude not to create a separate Excel file. Its spreadsheet output is added to the existing financial model from Task 2, `[Company]_Financial_Model_[Date].xlsx`, which keeps all quantitative data in one place. The tabs to add are a DCF (discounted cash flow) tab with full calculations, a sensitivity analysis tab, a comps tab with peer data, a precedent transactions tab if applicable, and a valuation summary tab.